Client-side context management can repeatedly cost a Claude model with preserved thinking, such as Claude Fable 5.2, its earlier reasoning, since a `thinking` block must match the conversation sent before it. This happens when a harness compacts history but keeps the tail, truncates on a rolling basis, or rewrites a pinned document each turn. It also happens when a summary produced by a second request, while the session carries on, is swapped in afterward. A one-time fix does not settle these causes, which are ranked tier 3 (recurring).